**Sonnet 5's default auto-compact window in Claude Code**

The default auto-compact window for Sonnet 5, which determines when Claude Code compacts a conversation automatically, was changed in version 2.1.247 on August 26, 2026. It became the model's full 1M context. As a result, Sonnet 5 sessions on the 1M window auto-compacted at about 967K tokens, up from about 934K.